**Worked example: redirect URI edits on a live Sign in with Claude app**

A team runs a live OAuth app for Sign in with Claude (beta), published from the Claude Console on the standard review path. Its homepage is `https://www.example.com`, and `example.com` is proven, meaning the team has verified control of it with a DNS record. No review is running. A redirect URI is the address where the browser lands after sign-in, and the team is weighing four edits.

1. **Add a URI on `127.0.0.1` for development.** Addresses on `localhost`, `127.0.0.1`, or `[::1]` need nothing proven, and no review begins.
2. **Add `https://app.example.com/callback`.** Proof of `example.com` reaches its subdomains, so this URI sits under the homepage's proven domain. Both the URI and the homepage must be on a proven domain, which they are, and no review starts. The same holds for a URI under the proven domain of an already registered redirect URI.
3. **Delete an old URI and reorder the rest.** Neither action requires proof or triggers a review.
4. **Add `https://login.example.net/callback`.** Nothing registered uses `example.net`. The team must prove that domain, the homepage must also be on a proven one, and the addition sends the app to review.

After edit 4, stricter rules apply until the review ends. Every redirect URI change, even a removal, needs the homepage on a proven domain, and each new non-local URI must be on one too. URIs that are already registered need no proof.